**Updating where an external key lives and how it is reached**

The identity of the KMS provider behind a Claude API external key config, together with its auth coordinates, is sent as one object whose shape depends on the cloud: `AWSExternalKeyConfig` for AWS, `GCPExternalKeyConfig` for Google Cloud, or `AzureExternalKeyConfigParam` for Azure. Null is accepted too, and the object may be omitted. Edits stop being possible after a workspace references the config, and a Google Cloud key's provider and `key_name` can never be edited. On Update External Key, this object goes in the `provider_config` body field.